**Porting an admin toolkit to Google Cloud**

Three small scripts keep a board-game rules assistant running: one creates project areas, one fetches token counts and one fetches daily dollar totals. All authenticate with an `sk-ant-admin` key. The team is now adopting Claude Models on Google Cloud (Anthropic managed) and wants to know what survives.

The key does not, since Admin API keys don't work on this platform, and most Admin API endpoints are not offered. The first script is retired, because workspaces are managed in the Claude Console.

Token counts remain available from the legacy usage report, `GET /v1/organizations/usage_report/messages`, and from the beta `GET /v1/organizations/analytics/usage`. The legacy cost report, `GET /v1/organizations/cost_report`, is absent, so the dollar script moves to the beta `GET /v1/organizations/analytics/cost`. These calls use the organization-level base URL, Google Cloud credentials and `roles/claude.admin`, the only predefined role that grants their permissions.